`POST /v1/agents` creates an agent in Claude Managed Agents, and it is where every flow begins. A session, the stateful interaction served at `/v1/sessions`, references a pre-created agent by its ID. The agent therefore has to exist before any session can start, which makes agent creation a prerequisite rather than an optional step.

```
POST /v1/agents
```